# Where Claude's Token Count API Lives on Google Cloud and Microsoft Foundry

The Claude Token Count API ("Count tokens in a Message") measures a Message without creating it. It accepts a POST request and returns `input_tokens`, the total across the messages, system prompt and tools. Besides `api.anthropic.com`, the API can be reached through Google Cloud (Anthropic managed), Microsoft Foundry and Google Cloud (Google managed). Each of these three has its own address and its own authentication setup.

**Google Cloud (Anthropic managed)** places two identifiers in the path, the Google Cloud project and the workspace ID:

```
https://claude.googleapis.com/v1/projects/$ANTHROPIC_GOOGLE_CLOUD_PROJECT/locations/global/workspaces/$ANTHROPIC_GOOGLE_CLOUD_WORKSPACE_ID/invoke/v1/messages/count_tokens
```

**Microsoft Foundry** puts its identifier at the front. The Foundry resource name becomes the subdomain, and the path carries an `/anthropic` prefix:

```
https://$ANTHROPIC_FOUNDRY_RESOURCE.services.ai.azure.com/anthropic/v1/messages/count_tokens
```

**Google Cloud (Google managed)** has the most distinct address. The other two URLs finish with `/v1/messages/count_tokens`, while this one finishes with `count-tokens:rawPredict`, written with a hyphen:

```
https://aiplatform.googleapis.com/v1/projects/$ANTHROPIC_VERTEX_PROJECT_ID/locations/global/publishers/anthropic/models/count-tokens:rawPredict
```

For credentials, the two Google Cloud routes send a bearer token in the `Authorization` header, and Microsoft Foundry sends an `api-key` header.

The model ID does not change among these three platforms. Anthropic's example request for each of them sets `"model": "claude-opus-5-5"` with no prefix. Amazon Bedrock is the contrast: its token-counting example names the same model as `anthropic.claude-opus-5-5`. A request body copied from Bedrock to Foundry or to either Google Cloud route therefore needs the `anthropic.` prefix removed to match those platforms' examples.